**`fullscreen` in `availableDisplayModes` for entry points**

`fullscreen` is the display mode that determines how Claude on the web presents an MCP App opened from an entry point, such as its listing on the Artifacts page. If the view (the rendered instance of the app's UI) supports `fullscreen`, Claude shows it full screen. An app that declares `availableDisplayModes` should therefore include `fullscreen` in it. Without `fullscreen`, the view appears in the conversation.